**My Agent SDK app needs to start dynamic workflows, and I'd rather not add an allow rule. What else works?**

A dynamic workflow is Claude Code's script for orchestrating many subagents, launched through a Workflow tool call. In the Agent SDK and `claude -p`, these routes also let it start:

- Run in auto mode, where the classifier reviews the call and can approve it.
- Run in bypass permissions mode.
- Return `"allow"` for the call from a `PreToolUse` hook.
- Approve it from your host: the MCP tool passed to `--permission-prompt-tool`, or an Agent SDK `canUseTool` callback.

Plan mode is an exception for hooks. There, the hook's approval alone doesn't start the workflow, so rely on your host's approval or a permission rule.